`/corporate-legal:tabular-review`, `/corporate-legal:diligence-issue-extraction` and `/corporate-legal:material-contract-schedule` support diligence in the corporate-legal plugin of Anthropic's Claude for Legal. The tabular review has one row per document, and every cell is cited. The issue extraction command pulls issues from VDR (virtual data room) documents according to house thresholds. The third command builds the material contracts disclosure schedule. All three produce drafts for attorney review.